**C#, PHP or Ruby code for async tools on Claude**

A C# developer who wants a starting program for async tools on the Claude Messages API appends this to the tutorial's address:

```
?sdk_languages=csharp
```

Swapping the value for `php`, `ruby`, `rust`, `go`, `java` or `typescript` selects those languages, and Python is the eighth language offered. Whichever you choose, copy the program's five parts in sequence into one file. The tutorial in question is titled "Build an async tool loop".